Prompts, in the Model Context Protocol (MCP), are predefined interactions for specific tasks. An MCP server exposes them to Claude as one of its three kinds of capability. The companions of prompts are tools, the actions Claude can perform, and resources, the data Claude can access. Someone who adds the server to Claude sees it as a connector.